The figure of 12,000+ accounting and bookkeeping firms comes from a connector listing on the Claude marketplace, where it is given as the number of firms using one bookkeeping automation platform. That platform is Dext. The count refers to firms on the platform itself, and it is the listing's own claim, stated while introducing Dext's connector for Claude.